Which kind of message carries tool output back to Claude? A user message does, even though the content was produced by the application's code. Suppose Claude asked for a price lookup and the application has the price ready. The next Claude API request includes the original messages, the assistant's response in which the lookup was requested, and a user message reporting the price. Inside that user message, the price is formatted as a `tool_result` block.